**Q: Writing error handling for the TypeScript Agent SDK. Which error values can show up on an assistant message, and does "model not found" always mean a typo?**

The optional `error` field on `SDKAssistantMessage` has the type `SDKAssistantMessageError`, which is one of twelve strings: `'authentication_failed'`, `'oauth_org_not_allowed'`, `'account_on_hold'`, `'billing_error'`, `'rate_limit'`, `'overloaded'`, `'invalid_request'`, `'model_not_found'`, `'server_error'`, `'max_output_tokens'`, `'cloud_credential_error'` or `'unknown'`.

`'model_not_found'` is broader than a misspelled name. It means the selected model either doesn't exist or isn't available to your account or deployment, so a real model can also produce it.

```typescript
function check(msg: SDKAssistantMessage) {
  if (msg.error === "model_not_found") {
    console.error("Model missing or unavailable to this account or deployment");
  }
}
```